Custom HTTP headers, a username and password, a Google Cloud service account key, and a signed JWT exchanged for an access token are the four kinds of Bundle credential that the beta Claude Tag API (Claude Enterprise organizations only) can add, update and delete. Their names are `bearer`, `basic`, `gcp_service_account_key` and `oauth2_jwt_bearer`. A request places that type's fields directly in the `auth` object and puts the name next to them in `auth.type`.